# Questions About Sandboxed Commands and Prompts in Claude Code

**I turned on `sandbox.autoAllowBashIfSandboxed`. Why does auto mode still ask about every command?**
On Claude Code v2.1.345 or later, that setting doesn't approve commands in auto mode. If you have a bare `Bash` ask rule, one that covers the entire tool, it applies to all Bash commands. Remove the rule, or narrow it to particular commands such as `Bash(git push *)`, and auto mode's classifier makes the decision.

**Why does plan mode prompt even for read-only commands?**
A bare `Bash` ask rule is the cause. Plan mode doesn't let the sandbox substitute for prompts, so the rule catches every Bash command, including sandboxed read-only ones. With no ask rule, the built-in read-only commands pass without a prompt, and other shell commands use the regular permission flow while you are still planning.

**What does the sandbox cover?**
It applies OS-level filesystem and network restrictions to Bash, PowerShell, and Monitor tool commands and their child processes. Permissions reach further: they govern which tools, files, and domains are available across Bash, Read, Edit, WebFetch, MCP, and other tools.

**Do my permission rules affect the sandbox?**
Yes. Paths and domains from permission rules in your settings are merged with those from sandbox settings to form the final sandbox configuration.

**Is the sandbox a security boundary?**
No, it isn't one.

**Can a rule block any tool?**
Not quite. As long as any other tool remains, neither a deny rule nor an ask rule can block `EndConversation`.